**Compliance settings reported for Claude Enterprise organizations**

`SettingRetrieveResponse`, the Claude Compliance API's effective organization settings object, reports a group of compliance-arrangement settings for Claude Enterprise organizations. These are the Claude Code zero data retention setting, the customer-managed encryption keys (CMEK) setting, and the US-only inference setting. The HIPAA configuration for Claude Code and Cowork is reported for Claude Enterprise organizations as well, and so is the unified HIPAA configuration, identified as `hipaa_full_configuration_enabled`.